"Restrict verified-domain connectors to your enterprise" affects new connection attempts only. After a Claude Enterprise organization turns it on, Claude accounts outside the organization are blocked from newly connecting supported services with an email address on a verified domain. Any connection that was made before the setting was enabled is not disconnected and remains in place.